An agent that gains or loses a tool midway through a conversation can't simply edit `tools` on Claude Opus 5.6. That parameter is among the things the Claude API's prefix check compares whenever a thinking block is returned, and a mismatch produces a 400 error by default. The pattern that passes the check, and also retains prompt cache hits, is in beta: add or remove the tools in a system message and send your platform's beta header.